"Can I delete the old one first and tidy up later?" asks a developer at a bicycle rental company, whose fleet tools lost their stored signing authority and received a replacement from the installer.

The answer for a Claude Enterprise MCP tunnel is no, because moving to a certificate authority (CA) that setup added follows a fixed order:

1. **Serve the new certificate.** Confirm with OpenSSL 3 that the stored CA signed the stored server certificate, and get the proxy to use it.
2. **Check the new CA.** An Owner compares the install's CA fingerprint with the CA that setup added, and then the tunnel is tested with a tool call.
3. **Revoke the old CA and the setup token.**

Revocation comes last for a practical reason: once a CA is revoked, requests fail immediately on any install that still uses it, until an Owner adds it again or it is replaced.